# Environment variable credentials on a self-hosted Claude Managed Agents server

An environment variable credential lets an agent's commands call an outside service while the sandbox holds only a placeholder for the secret. The egress gateway, a proxy named `cma-egress` that ships in the self-hosted release archive, puts the real value into requests to the hosts that the credential lists.

Readers of the guides for hosted Claude Managed Agents will find a statement that these credentials aren't supported with self-hosted sandboxes. That statement is about the hosted service. A server that you run yourself accepts environment variable credentials, provided that its egress gateway is on. The gateway is off by default.

The self-hosted server also applies validation rules of its own when you create such a credential. A request that breaks a rule is refused with a `400` error, and the error names the field at fault. Two of the rules concern where the secret may go and how it travels.

**Where it may go.** The `networking` field must have the type `limited`. Each host in its `allowed_hosts` must also appear in `egress.allowed_hostnames`, the server setting that lists the hosts the gateway connects to. A credential that lists `api.github.com` is refused unless the server lists `api.github.com` too.

**How it travels.** The `injection_location` field is required, and its JSON value must be `{"header": true}`. Omitting the field breaks the rule.

The field names differ in some SDK languages:

| JSON name | Java, PHP | C#, Go |
|---|---|---|
| `networking` | `networking` | `Networking` |
| `allowed_hosts` | `allowedHosts` | `AllowedHosts` |
| `injection_location` | `injectionLocation` | `InjectionLocation` |